**Serial rounds or one wide round: what decides it when tuning a Claude app against an eval?**

Categorize the remaining failures by root cause and check for this picture: a dozen dimensions, each contributing at most 2 failures, and none of them covered by the artifact you are tuning. When that holds, choose the wide round, known as a breadth pass, in which minimal coverage for every uncovered dimension is applied together. Under those conditions it covers more ground in one round than the serial hill-climbing loop will in ten.

The coverage condition matters. If the content already exists but the model didn't reach it, the failure is structural, and the fix is to reorganize the artifact instead of adding more. Outside the breadth-pass case, the usual rule is one change per round.